**Reading a full peer message and switching to auto mode in Claude Code**

Ctrl+O shows the whole body of a message sent from another Claude Code session. That step is needed because, since release 2.1.247, cross-session peer messages appear by default as a single line in the form `Message from @<sender>: <first line>`. The release also shortened the path to auto mode: one keystroke selects "Yes, and switch to auto mode", an option that appears with a tip about auto mode on Bash permission prompts.